Elena is deep in a database migration and needs some side research done on an unfamiliar part of the repository. Her usual trick is to open a second terminal with a second session, so that all the extra reading doesn't crowd out her migration conversation.

Subagents in Claude Code address that concern. A subagent runs in parallel with the main agent, the one Elena is talking to, but it has a completely separate context window. The context window is the finite space Claude holds in working memory, and it fills with prompts, files read, tool calls and their results.

Because the windows are separate, the subagent's exploration takes place outside Elena's primary context. For a task where she needs only the answer, the subagent does the work and returns just a summary to the main agent.